An engineering lead at a travel startup has a new workspace in her Claude API organization for a second product team. She wants to attach it to an identity federation rule that already exists, then confirm which workspaces the rule now has.

The Claude API's Federation endpoints for workload identity federation (WIF) keep a rule's workspaces on a path nested under the rule:

```
POST /v1/organizations/federation_rules/{federation_rule_id}/workspaces
GET  /v1/organizations/federation_rules/{federation_rule_id}/workspaces
```

The `POST` request is Add Federation Rule Workspace, which attaches a workspace to the federation rule. The `GET` request is List Federation Rule Workspaces, which she can call afterward as her check. Both use the rule's ID as `{federation_rule_id}`, and both require an OAuth access token with the `org:admin` scope from `ant auth login --scope org:admin` or a workload identity federation rule. Admin API keys are not accepted.